`precondition={"type": "content_sha256", ...}` on `memories.update` lets host-side code correct a memory without clobbering a concurrent writer. It applies to Claude Managed Agents memory stores (public beta), where a memory is a text file that persists across sessions. The hash comes from `mem`, the memory as it was read earlier. In the Python SDK:

```python
client.beta.memory_stores.memories.update(
    mem.id,
    memory_store_id=store.id,
    content="CORRECTED: Always use 2-space indentation.",
    precondition={"type": "content_sha256", "content_sha256": mem.content_sha256},
)
```

Should the hash no longer match, the API returns `409` with `memory_precondition_failed_error`.